The background marketplace check in Claude Code runs after a session starts and examines the plugin marketplaces that settings declare under `extraKnownMarketplaces`. One case it handles is a declared marketplace whose source has changed in settings. Claude Code responds by re-fetching that marketplace from the new source. The plugin load at session start is separate from this check and uses only files already on disk, without the network.